**query() during a dynamic workflow (Python Agent SDK)**

`query()` in the Python Agent SDK keeps streaming after Claude launches a Claude Code dynamic workflow, which is a JavaScript orchestration script that the runtime executes in the background. The stream stays live, and progress events come back through it while the workflow's agents do their work. Dynamic workflows need `claude-agent-sdk` 0.2.90 or later, which bundles a compatible Claude Code CLI.

```python
async for msg in query(prompt=prompt, options=options):
    if isinstance(msg, TaskProgressMessage):
        print(msg.usage.get("tool_uses", 0))
```